Claude Haiku 5.5 has narrower fallback support for streaming refusals, which are streams stopped by a safety classifier. Server-side fallback, which retries a refused request on another model inside the API, isn't available for Claude Haiku 5.5. Client-side fallback, which retries in the SDK, handles only some of the refusals that occur in a stream on this model.